**Q: If I use the Zoom plugin's CMake template for the Linux Meeting SDK, it makes the libmeetingsdk.so.1 link for me, correct?**

Correct. The CMakeLists.txt template in the Meeting SDK Linux reference of the partner-built Zoom plugin for Claude (anthropics/knowledge-work-plugins) runs `ln -sf libmeetingsdk.so libmeetingsdk.so.1` inside lib/zoom_meeting_sdk, creating a symlink (symbolic link) to the SDK library. Two copy steps follow. The template copies config.txt into bin/ using `configure_file` with `COPYONLY`, and it copies the SDK files from lib/zoom_meeting_sdk/ into bin/, which is also the template's output directory for the executable.

```cmake
execute_process(COMMAND ln -sf libmeetingsdk.so libmeetingsdk.so.1
    WORKING_DIRECTORY ${CMAKE_SOURCE_DIR}/lib/zoom_meeting_sdk
)

configure_file(${CMAKE_SOURCE_DIR}/config.txt ${CMAKE_SOURCE_DIR}/bin/config.txt COPYONLY)

file(COPY ${CMAKE_SOURCE_DIR}/lib/zoom_meeting_sdk/ DESTINATION ${CMAKE_SOURCE_DIR}/bin)
```